**I assumed the server would throw an error if my custom tool returned too much text, so I never added size checks. Is that a fair assumption on self-hosted Claude Managed Agents?**

No, and you should add the checks. On a self-hosted Claude Managed Agents server, long text in a custom tool result is cut without warning. The agent continues with a shortened result and nothing tells you that part of it is gone. Have the tool return only what the agent needs, such as the matching rows instead of the entire table.

Large documents and search results fail in a different way: they can end the session. Keep them small enough to fit the context window of the model that the agent uses.